A Java reporting service for a call center charts when agent sessions go idle. Some points sit later than they should, and the developer finds that he has been reading the time from a request header.

The `webhook-timestamp` header on a Claude Managed Agents webhook (beta) describes the delivery attempt, not the event. It is stamped when an attempt is signed and regenerated on every retry. That regeneration lets retries pass the SDK's freshness check, which rejects payloads more than 5 minutes old.

The moment the event occurred is in the payload's top-level `created_at` field. Its name varies by SDK language: Java and PHP use `createdAt`, while C# and Go use `CreatedAt`. Switching the Java chart to `createdAt` places each point at the time the session actually changed state.